# Design Note: Context Management for a Multi-Phase Analysis Agent

**Problem.** A Python agent will review sales data for several hundred stores using client-side database queries, in three phases: collect, analyze and report. The full run is expected to exceed the typical 200k token context limit.

**Mechanism.** Automatic context compaction lets a long-running agentic workflow continue beyond that limit. In the SDK-based form, described in a Claude Cookbook tutorial dated November 24, 2025, the `compaction_control` parameter of the Anthropic SDK (0.74.1 or later) makes the SDK request a summary when token usage passes a threshold, clear the history and resume from the summary. This design assumes an older model or a cheaper summarization model. A build on Opus 4.6 should use server-side compaction, as the tutorial recommends.

**Why the workload fits.** Multi-phase workflows are ideal for compaction when every phase can summarize its progress before moving on, so each phase here is designed to end with a short statement of results that the next phase builds on. The middle phase matches two more recommended patterns. It is iterative data processing, since the large dataset is handled one store at a time, and it is an extended analysis session spanning many entities.

**Where compaction stays off.** The report phase may include repeated revisions in which each step critically depends on exact details from all previous steps. Highly iterative refinement of that kind is a case to avoid, because summaries compress or omit details. If the revisions turn out to work that way, they will run as a separate task without compaction.